`docker compose logs tunnel-client`, filtered with `grep`, is the connection check for a Claude Enterprise MCP tunnel on Docker Compose. Run it in the install's deployment directory:

```bash
docker compose logs tunnel-client | grep -E "relay authenticated|at capacity"
```

A good result has `relay authenticated` lines, which show that Anthropic accepted the connect token, and those lines list your route names. It has no `at capacity` line. For a research preview tunnel in claude.ai, the check applies only on release 3.0.0 or later.